For easier debugging, the tool server that controls a commercial greenhouse's irrigation echoes the incoming request headers, access token included, in each tool's output. It also opens the valve first and looks at the token afterward.

Both behaviors need fixing before agents from a self-hosted Claude Managed Agents deployment connect. That deployment signs workload authorization grants and trades them at an OAuth authorization server for access tokens, which it presents to the MCP server.

The MCP server must verify or introspect the token before it acts on a request. Four things get checked: issuer, expiry, scope, and audience. A missing or invalid token is answered with `401`, and a missing scope with `403`. Only a request that passes reaches the valve.

The developer also removes the header echo, because tokens must be kept out of tool results. The same rule covers tool descriptions.